A physiotherapist has an idea for a scheduling product but no technical partner, and she assumes she has to recruit one before she can test anything. Anthropic's guide "The Founder's Playbook: Building an AI-Native Startup" disputes that assumption. It claims that a working prototype no longer depends on finding a co-founder with the right stack. What it takes instead, according to the guide, is a clear problem and a few focused sessions with a coding agent. The same guide says that validation cycles that once ran for months now take afternoons. By Anthropic's account, then, the physiotherapist needs to be able to state her problem clearly, and she can build a prototype with a coding agent without waiting for a technical co-founder.